**`auto_stop` with `handle_item()`**

`auto_stop` (TypeScript: `autoStop`; Go: `AutoStop`) should be false when your polling loop calls `handle_item()` (TypeScript: `handleItem()`; Go: `HandleItem()`). Both belong to the SDK helpers for Claude Managed Agents self-hosted sandboxes, in beta. `auto_stop` is the work poller option, on by default, that posts a stop signal after your loop body finishes with a work item. `handle_item()` is the `EnvironmentWorker` method that handles one already claimed work item, and it posts the stop itself. Use `False` in Python, `false` in TypeScript, or `param.NewOpt(false)` in Go.